While working in the Claude Desktop app, a marketing assistant named Joon types a web address into the built-in browser. The page opens, but a banner says "This site is blocked by your organization's policy," and Claude does nothing on it. He files a ticket asking why a blocked page loads at all.

This is the expected behavior. On Team and Enterprise plans, owners keep an allowlist of permitted sites and a blocklist of forbidden ones, and these apply to both the Claude in Chrome extension and the Claude Cowork built-in browser. The lists govern which URLs Claude can navigate to and act on. When a user manually types a blocked URL into the built-in browser, the page still loads with that banner, and Claude's tools are disabled on that page. If Joon needs Claude's help there, the change lies with an owner, who controls the lists.